Geography values on the example Workspace from the Claude API's beta List Workspaces endpoint (`GET /v1/organizations/workspaces`) are `"unrestricted"` for `allowed_inference_geos`, `"global"` for `default_inference_geo` and `"us"` for `workspace_geo`. Those three are grouped in the object `data_residency`. The same example shows type `"disabled"` for `human_review` and type `"internal"` for both `safeguards_storage` and `transcripts_storage`. That second group of three lives in the object `inference_data_privacy`.